**How do I sandbox sessions started by a Remote Control server? Is there a flag?**

Use a setting, because the flag isn't accepted. In Claude Code, you turn on sandboxing for the sessions that a `claude remote-control` server starts by setting `sandbox.enabled` to `true` in a settings file.

You may come across older commands containing `claude remote-control --sandbox`. That flag had no effect and was removed in v2.1.300, along with `--no-sandbox`. If you pass it after `remote-control`, the server exits with code 1 and reports `--sandbox is not supported by claude remote-control`, pointing you to `sandbox.enabled`. Remove the flag from your command, set `sandbox.enabled` to `true` in the settings file, and start the server again.